**Q: If I launch a long research skill in Claude Code, am I stuck watching it, or can I carry on working? I switch between the terminal, VS Code and the Desktop app.**

When the skill has `context: fork` in its frontmatter, it runs in a subagent, and that subagent can run in the background. You keep working, and the result arrives in your conversation when the subagent completes.

Where you invoke the skill matters. In an interactive terminal session, the subagent runs in the background by default. In the VS Code extension's chat panel or the Desktop app, it can run either in the background or in the turn that invoked the skill. If you would rather have Claude Code wait for the result, set `background: false` in the frontmatter.